On the Roles settings page in claude.ai (https://claude.ai/admin-settings/roles, under **Organization settings**), you set up custom roles and assign them to groups. Custom roles have an **Admin permissions** tab. If that tab includes a **Security posture** row, setting the row to **Can view** or **Can manage** can give the role access to the Security posture page, for members whose role type is **Custom**. **Owner access** is its own row on the tab, not a setting within the **Security posture** row.